**Test setup says Anthropic couldn't run the test. What do I do?**

*I finished creating my S3 bucket for Enterprise Frontier Safeguards and clicked **Test setup** in the Claude Console. Instead of passing, it told me that Anthropic couldn't run the test.*

Give it a few minutes, then rerun the test. That is the first step for this message when you connect customer-owned storage (a bucket in your own cloud account) for Enterprise Frontier Safeguards (EFS, in beta). If you've closed the **Connect storage** dialog, click **Finish setup** in **Storage destinations** and then **Test setup**. Should the same message keep coming back, report it to your Anthropic account team.